A town's recycling-questions bot runs on the Claude API, and its developer wants to know how much of `/claude-api latency-optimize` she can bend to her habits.

She decides which changes to examine, how deep to go, how often to check in, what form the answer takes and when to stop. The work also fits how her project already tests and measures.

Six ground rules stay fixed however she works:

1. A win needs the project's quality eval to hold and a measured drop in the wait.
2. Comparisons happen within one run.
3. "Can't tell" and "no changes recommended" are stated when true.
4. Spending and committing each need their own yes.
5. Changeable facts come from a page fetched in the session.
6. Seconds, quality and cost are reported together.